The session budget in Claude Managed Agents is a hard stop measured in dollars. Its job is to cap the damage when one agent session spends far more than intended. It is a backstop and does not make the work cheaper. Lowering cost per task is the role of a different control, the task budget (beta, on supported models only), which the model sees and paces itself against.